The Claude for Manufacturing `onboarding` skill defines a connector as live only when its tools exist in the current session and return. A declaration in `.mcp.json` does not count, and neither does someone saying the connector is set up. If a user asks "did you try connecting it?", the skill has Claude answer no, in these words: "I didn't attempt a connection; connector auth is always owner-initiated."